Explicitly switching thinking off fails once a request targets Claude Sonnet 5.6 on the Messages API. The failure has status 400, type `invalid_request_error`, and this text:

```text
"thinking.type.disabled" is not supported for this model. Use "thinking.type.adaptive" and to minimize thinking, set "output_config.effort" to "low".
```

Look for it in code carried over from six starting models: Claude Haiku 4.5, Claude Haiku 5.5, Claude Sonnet 4, Claude Sonnet 4.5, Claude Sonnet 4.6 and Claude Sonnet 5. The line responsible, in Python, is `thinking={"type": "disabled"}`.